**To start a Zoom meeting as host from an iOS app, I just reuse the attendee join call with the meeting number and passcode, right?**

No. The Zoom plugin for Claude, in the `anthropics/knowledge-work-plugins` GitHub repository, treats hosting as its own flow in the iOS Join/Start Pattern example of its Meeting SDK skill. For a host, the backend provides two things: the host's `ZAK` and a role-aware signature. The app then calls the start path with the host token.

The attendee flow differs. There the app requests a short-lived signature from the backend and calls join with the meeting number, passcode and display name. The host flow also has a final step of its own, in which the app validates host-only feature permissions before showing controls.